# Runbook: migrating Claude Managed Agents sandboxes on GKE to `v1beta1`

Use these steps for the `cma-sandboxes` release `cma` while GKE serves both Agent Sandbox API versions, not on 1.37.2-gke.1325000 or later.

**Step 1.** Delete the warm pool, which is empty on GKE, because the earlier controller's records on it would stop a later upgrade. Move pinned digests or `image.tag`, and remove `gke.sandboxAPIVersion` if set. Avoid Helm 4.0.0 to 4.1.0: it deletes an object whose API version changes, so the chart refuses it while both versions are served.

```sh
kubectl -n cma delete sandboxwarmpool cma-sandbox
helm upgrade cma oci://us-docker.pkg.dev/anthropic-public-registry/sandboxes/charts/cma-sandboxes --version <newer version> --namespace cma -f cma-values.yaml --wait
kubectl -n cma rollout restart deployment cma-dispatcher
```

**Step 2.** Migrate other applications' Agent Sandbox objects first. Then an empty patch stores every object as `v1beta1`; one left as `v1alpha1` cannot be read or deleted after the removal.

```sh
for type in sandboxes.agents.x-k8s.io sandboxclaims.extensions.agents.x-k8s.io sandboxtemplates.extensions.agents.x-k8s.io sandboxwarmpools.extensions.agents.x-k8s.io; do
  kubectl get "$type" -A -o jsonpath='{range .items[*]}{.metadata.namespace} {.metadata.name}{"\n"}{end}' |
    while read -r namespace name; do kubectl -n "$namespace" patch "$type" "$name" --type=merge -p '{}'; done
done
```

Repeat until each line ends in `patched (no change)`. Fix any refused object now, since Kubernetes accepts the next command unchecked. A cluster administrator runs it once:

```sh
for type in sandboxes.agents.x-k8s.io sandboxclaims.extensions.agents.x-k8s.io sandboxtemplates.extensions.agents.x-k8s.io sandboxwarmpools.extensions.agents.x-k8s.io; do
  kubectl patch crd "$type" --subresource=status --type=merge -p '{"status":{"storedVersions":["v1beta1"]}}'
done
```

If a type still records `v1alpha1`, GKE 1.37.2-gke.1325000 cannot update it and the cluster refuses every new sandbox.

**Step 3.** Repoint the owner references. Otherwise, once `v1alpha1` is gone, deleting a sandbox leaves its volume or Secret behind.

```sh
for object in $(kubectl -n cma get pvc,secrets,pods,services -o jsonpath='{range .items[?(@.metadata.ownerReferences[0].apiVersion=="agents.x-k8s.io/v1alpha1")]}{.kind}/{.metadata.name} {end}'); do
  kubectl -n cma patch "$object" --type=json -p '[{"op":"replace","path":"/metadata/ownerReferences/0/apiVersion","value":"agents.x-k8s.io/v1beta1"}]'
done
```